# Upgrade note: paused turns and `anthropic` 1.1.0

**Who this concerns.** Python services that stream through the Anthropic SDK's tool runner, `client.beta.messages.tool_runner(..., stream=True)`, and keep their own copy of the conversation so that they can restart after a failure.

**The version boundary.** A turn can end with the `stop_reason` value `pause_turn`, for example when a server-side tool reaches its iteration limit. Starting with `anthropic` 1.1.0, the runner picks such a turn up again by itself. Releases before 1.1.0 need separate handling, so check the installed version before relying on this.

**What your loop sees.** Every pass of `for stream in runner` hands you one turn as a stream. You read its events one at a time, and `stream.get_final_message()` gives you the accumulated message, including its `stop_reason`.

**How a pause looks in the copied history.** Compare the two kinds of turn that continue:

- After `tool_use`, the history gains the assistant turn and then the value of `runner.generate_tool_call_response()`, which is the user turn with the matching `tool_result`. Dropping that second entry produces a history that the Claude API refuses.
- After `pause_turn`, the history gains the assistant turn alone, because a paused turn has no tool-result turn.

One guard handles both:

```python
if message.stop_reason not in ("tool_use", "pause_turn"):
    break
tool_turn = runner.generate_tool_call_response()
if tool_turn is not None:
    history.append(tool_turn)
```

**Two things to verify while upgrading.** First, the `None` test is present, so that a pause never adds an empty entry. Second, the `stop_reason` test comes before the call. `generate_tool_call_response()` runs the tools, with all their side effects, and it must never be reached for a turn that stopped for some other reason.